# Writing a Router for `workflow_run.` Events in Python

Every event about a dynamic workflow run in Claude Managed Agents (beta) shares the `workflow_run.` prefix, so one small function can classify them all. The suffix places an event in one of four groups: creation (`created`), status (`status_running`, `status_idle`, `status_ended`), errors (`error`) or phases (`phase_started`, `phase_ended`). The function below takes the event's name and its payload as a dictionary.

```python
def classify(name: str, payload: dict) -> str:
    suffix = name.removeprefix("workflow_run.")
    if suffix == "created":
        return "creation"
    if suffix.startswith("status_"):
        return "status"
    if suffix.startswith("phase_"):
        return "phase"
    if suffix == "error":
        if payload["workflow_run_id"] is None:
            return "refused: " + payload["error"]["type"]
        return "run error"
    return "other"
```

The error branch splits in two because `workflow_run.error` serves two purposes. With an id present, it reports a run's error. With `workflow_run_id` set to `null`, no run was created, as happens when the server refuses a start. In both cases the `error` object has `type` and `message`, the fields that `result.error` has on `workflow_run.status_ended`.

One refusal deserves its own handling. Open runs are limited to 10 by default, and a start at that limit is refused as `max_workflow_runs_error`. That type shows up on no other event, so a router that looks up a run record before reading the payload would find nothing for the `null` id and could lose the signal.

The phase branch hides an asymmetry. Both phase events include `workflow_run_id` and `workflow_run_phase_id`, but only `phase_ended` has `phase_started_id`, which connects the end to its start. Downstream code should read that key only on end events.